`content_block_start` is the event that opens both halves of a server tool call in a streamed Claude API response, within the normal server-sent events (SSE) flow. For a `server_tool_use` block that Claude calls directly, `input_json_delta` events follow it, just as they do for a client `tool_use` block. For the result block, such as `web_search_tool_result` from web search, that single event carries the complete block and no deltas come after it.